Servers at an agricultural-forecasting company must identify themselves when they talk to Claude's authorization service, for example to finish linking a farm cooperative's account. The engineer worries that the company's little-known token issuer will have to be replaced with a big-name one.

It doesn't have to be, as long as it is an OpenID Connect issuer. In Claude Platform OAuth, a product's back end can authenticate its requests to `auth.claude.com` with a token from its own identity provider, through Workload Identity Federation, and any OpenID Connect issuer works. Guides exist for common identity providers.

An identity provider that issues tokens to the back end is also a requirement for Linked billing, the feature that lets customers pay through their own Claude organization. Claude Platform OAuth is in beta; it can change and might not suit production use.